**Q: Why does Claude Code warn me at startup about my allow rule `Bash(git * main)`? I only meant it to cover git commands on the main branch.**

The warning is about where the wildcard sits. Claude Code 2.1.246 (August 25, 2026) added a startup warning for Bash allow rules that place a wildcard before the subcommand. An allow rule is a permission pattern for shell commands that Claude is allowed to run. In this rule, the `*` comes right after `git`:

```
Bash(git * main)
```

A wildcard in that position matches more than the subcommand you had in mind. It also matches options inserted before the subcommand, so the rule can allow a wider set of commands than it seems to. Check whether you want that broader match.